**Claude Code refuses to resume a session started in Code Mode**

A Claude Code session keeps the mode it began in. One that started with the ordinary tools comes back with the ordinary tools, whether or not Code Mode's variable is set. One that ran in Code Mode, the experimental feature where Claude writes JavaScript for its tool calls, can't be reopened while the feature is off, because Claude Code refuses. To get back into it, make sure `CLAUDE_CODE_EXPERIMENTAL_CODE_MODE` still has the value `1` at the moment you run `claude --resume` or `claude --continue`.